Numbers Game – Square, the Claude marketplace plugin that lets accounting firms book clients' Square activity into QuickBooks Online or Xero, provides 24 tools. Every tool name begins with the prefix `square_`. Among them are `square_onboarding_assess`, `square_setup_accounts`, `square_status`, `square_list_locations`, `square_list_catalog`, `square_get_revenue_mappings` and `square_remove_revenue_mapping`. The marketplace also lists the plugin under the name NumbersGame MCP Square.